**Design note: context management for a sequential ticket agent**

*Scope.* The agent is written in Python on the Anthropic SDK tool runner (`client.beta.messages.tool_runner`), runs on a model older than Opus 4.6, and processes support tickets one at a time. SDK-based compaction, as described in the Claude Cookbook tutorial of November 24, 2025, fits this case. On Opus 4.6 the recommendation would be server-side compaction.

*Problem.* An unmanaged history grows linearly, becomes polluted with finished work, compounds costs, slows responses and can eventually reach the 200k token context window. Pollution here is concrete: Ticket A's classification and drafted response are still present while Ticket B is being worked. Compounding is equally concrete, since every API call for ticket five resends what tickets one through four produced.

*Retention rule.* A closed ticket should survive only as a short completion summary stating that it was resolved, its category and its priority. Its full classification output, knowledge base search and response draft should go.

*Mechanism.* Pass `compaction_control` to the tool runner. When token usage exceeds a threshold, the runner injects a summary prompt as a user turn, clears the history and resumes with only the summary. The parameter requires `enabled`, a Boolean, and accepts three optional fields:

- `context_token_threshold` sets the token count that triggers compaction.
- `model` selects the summarization model. When it is omitted, the main model does the work, so a cheaper summarizer has to be named here.
- `summary_prompt` provides a custom prompt for generating summaries, which makes it the place to express the retention rule above.